`MCP_INSPECTOR_SECRET_STORE` is the environment variable that tells the MCP Inspector which secret store to use for credentials: `keyring`, `file` or `memory`. Setting it to `keyring` triggers the file-to-keychain hand-off, in which the contents of the secrets file move into the OS keychain, just as they do when the Inspector finds a newly available keychain at start. The other two values work differently: `file` and `memory` never copy anything out of the keychain.

```bash
MCP_INSPECTOR_SECRET_STORE=keyring mcp-inspector
```